A platform engineer at a grocery-delivery company freezes changes over the holidays by denying everything that starts with `Create`, `Update` or `Delete`. She then wonders whether the organization's keys held outside Claude can still be added or removed.

That policy does not block those two calls. On Claude Platform on AWS, the external key routes use their own verbs in the `aws-external-anthropic` IAM namespace:

```text
POST   /v1/organizations/external_keys       RegisterKey
GET    /v1/organizations/external_keys       ListKeys
GET    /v1/organizations/external_keys/{id}  GetKey
POST   /v1/organizations/external_keys/{id}  UpdateKey
DELETE /v1/organizations/external_keys/{id}  DisableKey
```

The create route needs `RegisterKey` and the delete route needs `DisableKey`, names that `Create*` and `Delete*` wildcards don't match. `Update*` does catch `UpdateKey`. To complete the freeze, she denies `RegisterKey` and `DisableKey` by name. CloudTrail records all five actions as Management events, which are control-plane operations.